Some Claude workloads have nobody waiting on an immediate answer. If a job can tolerate up to 24 hours before its results come back, it can run at half the cost with no loss in quality. The Claude Platform feature that offers this exchange of turnaround time for a 50% saving is the Batch API.